**I printed my secret's env var inside the sandbox and it's not my key. Did the vault mangle it?**

*New here. I stored the key as an `environment_variable` credential, and the value the agent sees looks like nonsense.*

Your key is intact. Claude Managed Agents (beta) puts an opaque placeholder in the sandbox, and the real secret replaces it at egress, as the outbound request leaves. Any code running inside the sandbox reads only the placeholder.

This design works for clients that send the secret value verbatim in an outbound request. The value also has to sit in a location that the credential's `injection_location` enables, meaning request headers (`header`) or the request body (`body`). A script that copies the variable straight into an enabled header is a good fit. These credentials are not yet supported with self-hosted sandboxes.